An agent that works over many tasks or many sessions needs somewhere to record its progress other than the context window, which is finite. The Claude API meets that need by letting the agent keep structured notes as files under a `/memories` directory. This storage is external and persistent, so what the agent saves there remains available without occupying active context the whole time. The feature is the memory tool, and its type identifier is `memory_20250818`.